**What goes at the top of the file**

A developer at a construction firm has written a Markdown guide for pulling tables out of supplier PDFs and merging bid documents. He wants Claude to discover the guide by itself, but the file begins with a plain heading and nothing that identifies its purpose.

To serve as an Agent Skill, a package of instructions that Claude uses automatically when relevant, the guide becomes the body of `SKILL.md`. Above it goes YAML frontmatter, which provides discovery information. The frontmatter sits between two `---` lines and has `name` and `description` fields:

```yaml
---
name: pdf-processing
description: Extract text and tables from PDF files, fill forms, merge documents. Use when working with PDF files or when the user mentions PDFs, forms, or document extraction.
---
```

Claude loads these two fields at startup and compares requests with the `description` to decide whether to trigger the Skill.